The on-demand diagnostics tool, added to Claude Code for VS Code in version 2.1.285, lets Claude in the panel read the current errors and warnings in VS Code's Problems panel at any time, not only right after it edits a file. That release also added a note in VS Code under a restored tab's last message, shown when a window reload interrupted the message and no reply will follow.